**Q: As an admin, I set `forceLoginGatewayUrl` to an Anthropic-operated gateway. Will Claude Desktop's Code tab pick up our managed settings from that setup?**

It will under specific conditions, following a change in Claude Code 2.1.300 on October 14, 2026. Claude Desktop's Code tab was changed to apply managed settings when `forceLoginGatewayUrl` names a gateway that is operated by Anthropic and that serves the session's hostname. Both parts matter: the gateway has to be Anthropic-operated, and it has to serve the hostname the session uses. One more requirement comes with the change: that gateway must be reachable at start. Make sure users' machines can reach it when a Code tab session starts.